Finding out whether a cited work is open access, and where it can be read legally, is a check run on one citation at a time. The answer has two parts: the open-access status, and the best legal landing-page or PDF URL, both from Unpaywall. Scholar Sidekick, a citation plugin in the Claude marketplace, returns them through its tool `checkOpenAccess`.